**`CLAUDE_RUNNER_SKIP_GIT_VERIFY=1`**

`CLAUDE_RUNNER_SKIP_GIT_VERIFY=1`, set in the runner's environment, turns off a check that a Claude Code self-hosted runner makes after the `checkout` lifecycle hook returns: that `CLAUDE_RUNNER_CHECKOUT_PATH` contains a `.git`. It is meant for hooks that materialize a non-git source, such as Perforce or an unpacked tarball. Git-based flows like working-branch creation and pushing results still require a git checkout, so outcomes from a non-git tree are exported with a `post-session` hook. Self-hosted environments are in public beta on Team and Enterprise plans.